**SDK call or plain HTTP? Two calls that start a Linked billing link**

A Python back end that links customers through Linked billing (Claude Platform OAuth, beta) makes two early calls that differ in tooling and in frequency.

| | Create the user profile | Pushed authorization request |
| --- | --- | --- |
| Tool | Anthropic Python SDK | Plain HTTP |
| Frequency | Once for each profile | Once for each button click |
| Value to read from the response | `id` | `request_uri` |

**The SDK call.** A user profile is the record in your organization that stands for a customer, and the SDK has a method for creating one:

```python
import anthropic

client = anthropic.Anthropic()
profile = client.user_profiles.create(
    name="Example Customer Inc.",
    external_user_details={"reference_id": "cust_2abc3def"},
)
print(profile.id)
```

The printed ID looks like `uprof_01HV9Z`. Keep it with the customer's record. Running this code again produces a second profile, even though `reference_id`, your own ID for the customer, is unchanged. An organization that Anthropic has limited to billing customers must also send `"access_type": "passthrough"` to be able to bill the profile.

**The HTTP call.** The approval itself starts at `auth.claude.com`, a host that no Anthropic SDK covers. The back end sends a POST to `https://auth.claude.com/v1/oauth/par`, which hands over the approval's details directly instead of routing them through the browser. In Python, `httpx2` comes with the Anthropic SDK, and `httpx2.post` can send the request with a JSON body.

The two calls meet in one field: the stored profile ID becomes `user_profile_id` in the pushed authorization request.